`phone:master` is the classic Zoom OAuth scope for viewing and managing all sub accounts' Zoom Phone information, and reporting and billing APIs are part of it. The reporting side includes Get operation logs report, Get call charges usage report and List past call metrics. The billing side includes List billing accounts and Get billing account details. The Zoom plugin in Anthropic's knowledge-work-plugins repository gives this list in `classic-scopes.md`.